# Code review: a Claude Code plugin before its first release

The pull request adds a plugin that will ship from a `github` source in the team's marketplace. The author expects teammates to receive every merged commit. The plugin root includes `package.json` and `yarn.lock`, and the manifest, `plugin.json`, contains this field:

```json
{
  "version": "1.0.0"
}
```

**Comment 1: the pinned version blocks the commit tracking you want.** For this source type Claude Code reads the manifest's `version` first, the marketplace entry's `version` second, and falls back to the source type only when both are missing. With `1.0.0` fixed in the manifest, teammates keep their cached copy until someone edits the string, however many commits get merged. Delete the field here and confirm that the marketplace entry doesn't set one.

**Comment 2: `yarn.lock` gets no automatic dependency install.** Claude Code installs a copied plugin's Node.js packages only from `bun.lock`, `npm-shrinkwrap.json`, or `package-lock.json`. A skipped install is easy to overlook, because the plugin loads anyway and only the pieces that import the missing packages may fail. Replace the file with an npm lockfile, or install the packages from a hook into `${CLAUDE_PLUGIN_DATA}`, the plugin's persistent data directory.

**Comment 3: some dependencies need the hook regardless of lockfile.** The description mentions a Python helper and a package that compiles a native module in its install script. The automatic install provides neither Python dependencies nor builds that depend on lifecycle scripts, and it also can't supply non-registry packages such as git dependencies. Install these from a hook into `${CLAUDE_PLUGIN_DATA}`.